**How do I run the dynamic spawn demo and see which agent called what?**

After defining the functions from the Claude Cookbook recipe "Async multi-agent orchestration" (June 2026, Anthropic Python SDK with asyncio), run this notebook cell:

```python
answer = await run_spawn_lead()
print(f"\n[lead final answer]\n{answer}\n\nTool-call summary:")
print_trace()
```

`run_spawn_lead()` starts the lead agent, which spawns its helper subagents, and it returns the lead's final answer. `print_trace()` then lists tool-call counts for each agent. In the recipe's sample run with `claude-opus-4-8`, one line of that summary read `helper1: 1×sleep, 1×send_message, 1×wait_for_message`. The client, `anthropic.AsyncAnthropic()`, reads `ANTHROPIC_API_KEY` from the environment, and the recipe says a run typically takes under thirty seconds.